Where does a response schema go in a Claude API request, and where does the answer show up? The answer arrives as JSON inside the response's text content block. The schema goes under a `schema` key, next to `type: "json_schema"`, and both sit in `output_config.format`. This feature is called JSON outputs. Developers who use an SDK helper skip writing the field by hand, since the helper fills it in and converts the response to their type.

```json
{
  "model": "claude-opus-5-6",
  "max_tokens": 1024,
  "messages": [{"role": "user", "content": "Extract the email address: John Smith (john@example.com)"}],
  "output_config": {
    "format": {
      "type": "json_schema",
      "schema": {
        "type": "object",
        "properties": {"email": {"type": "string"}},
        "required": ["email"],
        "additionalProperties": false
      }
    }
  }
}
```